Claude Code runs in the terminal and sits alongside whichever IDE and development tools a developer prefers, with no requirement to change workflow. It can also extend its own capabilities by using the developer's tools. Two kinds are named by Anthropic: command line tools, with Git as an example, and MCP servers, with GitHub as an example.